**Q: New here. What's the layout when a Claude Code skill sets several options at once?**

Each field goes on its own line between the two `---` markers at the top of `SKILL.md`, a block known as YAML frontmatter. This file sets four fields:

```yaml
---
name: my-skill
description: What this skill does
disable-model-invocation: true
allowed-tools: Read Grep
---

Your skill instructions here...
```

`name` is the command name shown in the `/` menu, and `description` helps Claude decide when to apply the skill. `disable-model-invocation: true` stops Claude from loading it automatically. `allowed-tools: Read Grep` lists tools that Claude can temporarily use without asking permission once the skill is invoked. The Markdown instructions follow the closing `---`.